The Wonder plugin, which lets Claude create and edit designs on a canvas of real code, lists tools for files, sessions and artboards in the Claude marketplace. Four of them concern files and sessions, and three concern artboards on the Wonder canvas.

Files and sessions:

```
list_files
open_file
close_file
finish_session
```

Artboards:

```
create_artboard
get_artboards
finish_artboard
```